**Q: I assume I'll need to strip the answers out of the student version before printing it. Right?**

No editing should be needed. In Anthropic's k12-check-for-understanding skill, which builds short formative math checks, the student file (`cfu_[topic-slug]_student.html`) is meant to be printable and distributable as-is.

It holds three kinds of content: the item prompts, the answer choices (or response space when an item is constructed-response, meaning the student writes out an answer), and a line for name and date. Everything else is kept out. The skill's instructions specifically exclude a meta block, any marker of the correct answer, a source label and next-step language. The correct answer and the interpretation guide appear in the separate teacher file.